A moving company's estimate writer runs on Kubernetes with SPIRE. To get its identity token to the app, a contractor had a startup script drop the token into a folder on the node. The token goes stale there and stays on disk.

For Workload Identity Federation with the Claude API, the Kubernetes pattern is a spiffe-helper sidecar, which fetches the JWT-SVID (SPIRE's signed token) and refetches it before expiry. The pod is wired as follows:

- Mount the host's SPIRE Agent socket into the sidecar.
- Add an `emptyDir` volume with `medium: Memory`.
- Mount that volume at `/var/run/secrets/anthropic.com` in both the sidecar and the application container.
- Set `ANTHROPIC_IDENTITY_TOKEN_FILE=/var/run/secrets/anthropic.com/token` on the application container, with the helper writing a file named `token` there.

The SVID is a bearer credential, and the memory-backed volume means that it never reaches the node's disk.